# Decision guide: which Claude Code session follows your MCP task?

An MCP task is a long-running job executed by an MCP server (Claude Code v2.1.304 or later). Claude Code follows it from particular sessions only, so the way you come back determines whether Claude receives the result.

**Did you background the session?** On v2.1.330 or later, the task goes along to the background session when it was started in the current main conversation, you hadn't made Claude wait, and its server is remote with no `headers` and no `headersHelper`. In that case, attach to the background session and ask Claude for the result.

**Did you stay inside Claude Code?** Running `/clear` or `/branch`, or using `/resume` to switch to another session that isn't in the background, doesn't lose the result. It lands in whichever conversation is current, as long as Claude Code hasn't been closed. If you exit afterward, the session to pass to `claude --resume` is the one in which the task started.

**Are you returning to the task's session interactively?** With `claude --resume`, `claude --continue` or `/resume`, and a session that isn't running in the background, following restarts when the server connects. If the job completed in the meantime, Claude gets the result provided the server still knows the task. Leave the server's name and connection settings as they were.

**Are you starting fresh, forking or running one shot?** A brand-new session, a `--fork-session` session and a resume inside a one-shot `claude -p "<prompt>"` run all leave the task unfollowed. Attach to the session that holds it, or resume that session interactively or with `--input-format stream-json`.